Not every user message asks for a change. Someone may be explaining a problem, posing a question, or just thinking aloud, and in those cases the right output is an assessment: the model reports what it found, stops, and holds off on any fix until asked. This rule is the exception paragraph of Anthropic's autonomy block, a system prompt addition for Claude Fable 5.1 that otherwise instructs the model to continue with requested work and not to pause for permission.